A person who encounters abuse, harassment or other unacceptable behavior in the claude-tag-plugins community may bring it to the community leaders who handle enforcement. According to the Code of Conduct of anthropics/claude-tag-plugins, every complaint will get a prompt and fair review and investigation, and every community leader is obligated to respect the reporter's privacy and security. The address the document gives for these reports is opensource@anthropic.com.